# Worked example: one deploy turn with Managed Agents async tools

A Python program has created a Claude Managed Agents session with `async_tools={"type": "enabled"}` and has finished one turn on it. The user now types "Deploy main to staging." The program keeps a set named `seen` of event IDs that it has handled.

**Before sending.** The history contains the first turn's idle event. The program lists it with `client.beta.sessions.events.list(session.id, types=["session.status_idle"])` and adds its ID to `seen`, so replaying it can't close the deploy turn. Then it sends the `user.message`.

**Connecting.** Events that occurred before the stream opened aren't delivered on it, so the program opens the stream and then fetches the history:

```python
with client.beta.sessions.events.stream(session.id) as stream:
    history = [e for e in client.beta.sessions.events.list(session.id) if e.processed_at]
    events = itertools.chain(history, stream)
```

It records every result found in `history` before it handles `events`, and ignores any ID already in `seen`.

**Calls arrive.** Suppose three tool-use events come in while the session is `running`, each carrying `evaluated_permission`:

1. An `agent.custom_tool_use` with `"allow"` starts a thread that runs the program's own tool.
2. An `agent.mcp_tool_use` with `"ask"` starts an approval thread. An `agent.tool_use` with `"ask"` would be treated the same way.
3. An `agent.custom_tool_use` with `"deny"` is not run.

**An idle that isn't the end.** A `session.status_idle` event appears with `stop_reason.type` equal to `"requires_action"`, so the program keeps reading. Such an event might never come in an async session, which is why the calls were handled on arrival.

**The end.** A later idle has a different stop reason, and the turn is over. Had that event carried `stop_details`, the program would print `stop_details.type` to report an early stop such as a refusal. A `session.status_terminated` event would have ended the turn as well.